**Q: Through our gateway to Amazon Bedrock, Claude Code shows no error, but every reply is slow and lands all at once. Why has streaming vanished?**

That pattern fits a gateway doing two things together: dropping the `Content-Type` header and re-emitting Bedrock's stream as server-sent events. With no header, Claude Code assumes the body is Bedrock's binary event stream, fails to decode it, and falls back to a slower non-streaming path on each turn. You see a response only after it's complete.

In this situation, tell Claude Code to read the body as server-sent events:

```bash
export CLAUDE_CODE_DISABLE_BEDROCK_CONTENT_TYPE_DEFAULT=1
```

You can also fix it at the gateway by forwarding the `InvokeModelWithResponseStream` body and its `Content-Type` header unmodified.